A supervisor approving journal entries above a threshold, management reviewing financial statements and key metrics, and someone verifying a three-way match of PO, receipt and invoice are all controls carried out by people exercising judgment. The same holds for preparing and reviewing account reconciliations, observing and counting physical inventory, approving vendor master data changes and approving customer credit. Anthropic's audit-support skill, in the finance plugin, classes these as manual controls and notes that they typically involve review and approval.